**Telemetry arrives with no token after a Google sign-in**

Aiko, an IT administrator at a media agency, notices that the company's OpenTelemetry collector turns away data from Claude Code in the terminal. **Collector authentication** in the Enterprise Admin Console is set to **Reuse the inference credential**, the option that passes the model-request token on to the collector, and her developers sign in to Google from inside Claude Code.

That in-app Google sign-in is the cause. Claude Code doesn't reuse the Google token, whatever **Collector authentication** says, so the collector gets no token from these sessions.

To send a credential, Aiko sets an **OTLP headers helper script** in the console and installs it on each computer. The script's headers go with the telemetry from every session. It runs only on a computer that accepts the organization's commands.